A project upgrade in claude.ai does two things: it archives the classic project, and it creates an upgraded project in the new projects experience with an ID of its own. The project tag endpoints (beta) accept either the classic ID or the upgraded ID. It follows that an archived classic project might be one that went through an upgrade.